**Questions and answers: effort and thinking in the Claude API**

Thinking is the reasoning Claude does before it answers. Effort is the setting to raise when requests need more reasoning and to lower when they need less.

*Will higher effort force a thinking block into every response?*
No effort level guarantees one. With adaptive thinking, Claude skips thinking on requests it can answer directly, and that is the most likely reason a block is missing. Raising effort is still the right move if those requests needed more reasoning.

*Can I change effort in the middle of a conversation?*
Yes, with per-message effort, which keeps the cache. The top-level effort belongs to the cached prompt, as does `thinking.type`, and a change to either can stop cached content from matching. Hold both steady for the whole conversation.

*Can effort make summaries stream during the reasoning?*
On Claude Opus 5.6 and Claude Sonnet 5.6, no request setting can. Each thinking summary arrives once the reasoning has ended, so leave the stream open. During the wait, an estimated token count (beta) can show progress, and thinking titles (beta), requested in place of summaries, can show what Claude is working on.

*Should I lower effort when an answer is cut off?*
That depends on the request. A `stop_reason` of `max_tokens` means thinking plus text reached the limit. Lower effort if the request didn't need the reasoning, and raise `max_tokens` if it did.